**How do I create a skill from Python and then look it up again later?**

Both operations live under the beta namespace of the Anthropic Python SDK, at `client.beta.skills`. Calling `client.beta.skills.create(**params)` sends POST /v1/skills and gives you back a `BetaSkill`. To fetch an existing skill, pass its ID to `client.beta.skills.retrieve(skill_id)`, which sends GET /v1/skills/{skill_id}. That call returns a `BetaSkill` too, so creation and retrieval hand you the same type.

```python
skill = client.beta.skills.create(**params)      # BetaSkill
fetched = client.beta.skills.retrieve(skill_id)  # BetaSkill
```

Here `params` stands for the creation parameters, and `skill_id` is the ID of the skill you want.